A law firm's IT manager wants different people to receive different settings in their Office assistant. A colleague at another office is connecting the same add-in to Amazon's cloud. Both ask whether Microsoft sign-in has to be switched on.

It does in both cases. In the Claude Office add-in's direct cloud setup, run through `/claude-for-msft-365-install:setup`, two things need this manifest setting:

```
entra_sso=1
```

The first is the `bedrock` path, where the add-in calls AWS Bedrock directly. The second is per-user config, delivered either by a bootstrap endpoint (a hosted endpoint for per-user MCP servers, skills or dynamic config) or by extension attributes. The reason is the same for both: the add-in acquires the user's Entra ID token to authenticate those flows. The plugin's `manifest.md` command file has an Entra SSO section on the setting.